A frontend developer wants the browser to show what a team of agents is doing as it happens and asks which pieces she must write herself. In Anthropic's Deal Desk workshop for Claude Managed Agents, exercise 5 bridges a session's events to the UI. In `app/api/stream/[id]/route.ts`, she combines `sessions.events.list` with `sessions.events.stream` and emits the result as SSE. The supporting code is already provided and worth reading. `lib/sse.ts` holds the SSE encoder, dedup and error bridge, and `lib/chat.ts` is the reducer that turns events into chat messages. Per-thread event streams live in `app/api/stream/[id]/thread/[threadId]/route.ts`, and `app/api/session/[id]/threads/route.ts` lists sub-agent threads with `threads.list`.